Zoom QSS (Quality of Service Subscription) reports seven quality metrics, as listed by the partner-built Zoom plugin for Claude in Anthropic's knowledge-work-plugins repository. Bitrate is the data transfer rate, latency is network delay, jitter is the variation in latency, and packet loss refers to lost data packets. Resolution gives the video resolution, frame rate gives video FPS, and CPU usage gives the load on the client's CPU.